**`terminalSequence` under GNU screen (Claude Code hooks)**

`terminalSequence` is the JSON output field in which a Claude Code hook returns a terminal escape sequence, such as an OSC desktop notification or window title, for Claude Code to emit. When Claude Code runs inside GNU screen, those OSC sequences reach the terminal application only while Claude Code's window is the one screen is showing. A background window's sequences don't get through, so Claude Code's window has to stay in view.